The Security posture status `control_failed` indicates that a control was attested as Failed. Anthropic's sample detection rule for this status alerts so that someone follows up on the control. It reads Compliance API Activity Feed activities stored in a security information and event management (SIEM) system, and it ignores `system_actor` activities, since an automatic change such as a `lapsed` attestation keeps the existing status.

```sql
type == "org_security_control_attestation_updated"
AND status == "control_failed"
AND actor.type != "system_actor"
```